Cleaning up a permissive rule looks like it should only reduce what Claude can reach, but in Claude Tag it can do the opposite. The channel's environment, the sandbox where Claude works, might permit requests that the rule had been stopping, and those requests can go through once the rule is gone. The warning covers both kinds of domain entry, allow as well as block, whenever one is deleted from a Bundle through the beta Claude Tag API for Claude Enterprise organizations.